**External organization (Enterprise Frontier Safeguards)**

The external organization holds customer traffic for a company that offers Enterprise Frontier Safeguards (EFS) on Claude to its own customers, who are called end customers. All end customers are served from it, and it stays separate from the organization that the company uses internally. Two platforms use a different container. On Claude Models on Google Cloud (Google managed), end customers are served from a separate project instead. On Amazon Bedrock, they are served from a separate account instead.